An engineer moving a travel-booking assistant from a cloud environment to her own servers starts drafting a startup script. It would copy each traveler's saved notes onto disk and tell the agent where to find them.

With Claude Managed Agents (beta), the script is unnecessary. A memory store attached to the session is handled by the self-hosted worker, which is `ant` CLI 1.33.0 or later, or `EnvironmentWorker` from the Python, TypeScript or Go SDK. On claiming a work item whose session has stores attached, the worker downloads each one to its `mount_path`. Java and PHP spell that field `mountPath`, and C# and Go spell it `MountPath`.

The location is the same directory under `/mnt/memory/` that cloud sessions use, and the session's system prompt already describes it to the agent. A store named "User Preferences", for instance, appears at `/mnt/memory/user-preferences/`.